An IT engineer at a furniture retailer is writing a program to administer two things: the organization where developers build a shopping assistant on the Claude API, and the organization where store staff use claude.ai. He needs to know what credential the program should present.

Programs manage Claude organizations with Admin API keys and tokens, and these exist for both kinds of organization. The developers' side is a Claude Console organization. There, a Console Admin API key manages the whole organization, and only admins create one, so he asks an admin for it. The staff side is a Claude Enterprise organization. There, an Enterprise Admin API key manages the organization through the APIs that its scopes cover. The Developer API keys that the shopping assistant uses serve another purpose: they call Claude in one workspace or several.